# Briefing: creating and listing external keys, federation issuers and federation rules

Three organization collections in the Claude API's beta reference share one convention. A `POST` to the collection path creates a resource, and a `GET` to the same path lists them.

**External key configs.** The path is `/v1/organizations/external_keys`. Create External Key produces a config that the caller's organization owns, and List External Keys returns the configs in that organization. A further endpoint checks an individual config: `POST /v1/organizations/external_keys/{external_key_id}/validate` validates it against the customer's KMS (key management service).

**Federation issuers.** These are workload identity federation resources, and their path is `/v1/organizations/federation_issuers`. Create Federation Issuer is the `POST`, and List Federation Issuers is the `GET`.

**Federation rules.** Also part of workload identity federation, they live at `/v1/organizations/federation_rules`. Create Federation Rule is the `POST`, and List Federation Rules is the `GET`.

```
POST /v1/organizations/external_keys
GET  /v1/organizations/external_keys
POST /v1/organizations/federation_issuers
GET  /v1/organizations/federation_issuers
POST /v1/organizations/federation_rules
GET  /v1/organizations/federation_rules
```

**Credential warning for the federation calls.** The four issuer and rule requests above each state the same condition: they require an OAuth access token with the `org:admin` scope, and Admin API keys are not accepted. Teams whose scripts authenticate with an Admin API key need that OAuth token before they can create or list issuers and rules.